An organization whose buckets don't fit on one page of results has two options in the Admin API for Enterprise Frontier Safeguards (EFS, beta) customer-owned storage. It can ask for larger pages, up to 1,000 items rather than the default 20, with `?limit=`. It can also continue from where a response stopped by passing that response's `next_page` value as `?page=`. Both parameters belong to the endpoint that lists buckets newest first, `GET /v1/organizations/external_storage`.